A developer has a Node.js backend for a recipe-sharing site and wants it to suggest ingredient substitutions with Claude. Her first plan is to write HTTP requests by hand, and she wonders whether a ready-made package exists for TypeScript.

The Claude API has a TypeScript SDK, published as the npm package `@anthropic-ai/sdk`. One command adds it to the project:

```bash
npm install @anthropic-ai/sdk
```

In the code, the client class is the package's default import, named `Anthropic`, so the import line has no curly braces:

```typescript
import Anthropic from "@anthropic-ai/sdk";

const client = new Anthropic();
```

From there, the substitution feature sends its questions to Claude through `client.messages.create`. The package name is the same in the install command and in the import statement: `@anthropic-ai/sdk`.